**A stale tree size makes recent events seem uncovered**

If an HTTP client replays an old checkpoint response from its cache, the verifier sees a tree size smaller than the real one and concludes, wrongly, that newly served Access Transparency events fall outside the log. Checkpoints, the signed statements of log size and root hash, must therefore never be cached. The Compliance API's beta transparency log signals this with `Cache-Control: private, no-store`, the same header it sets on proofs, keys, partial tiles and error responses.